A board game companion app answers rules questions. Every request from its PHP backend sends the same long rulebook as instructions to Claude Opus 5.6, followed by one short question. The developer wants the platform to reuse that repeated text across requests.

Prompt caching on the Claude API fits this case. In the Anthropic PHP SDK, the `system:` argument takes an array of text blocks, and the cache marker, `cacheControl`, is set on the last block. Array-shape syntax with camelCase keys is the idiomatic way to write it:

```php
$message = $client->messages->create(
    model: 'claude-opus-5-6',
    maxTokens: 16000,
    system: [
        ['type' => 'text', 'text' => $longSystemPrompt, 'cacheControl' => ['type' => 'ephemeral']],
    ],
    messages: [['role' => 'user', 'content' => $question]],
);
```

The rulebook goes in `$longSystemPrompt`. If the app splits its instructions into several blocks, the marker belongs on the final one.